**Four tempting shortcuts with your own policy engine (self-hosted Claude Managed Agents 0.20.0)**

These points apply when your own authorization service, also called a policy engine, controls access in place of the built-in roles. Release 0.20.0 renames some of the actions that rules allow or deny, and it splits others into narrower ones.

**"Upgrade the servers now and fix the rules afterward."** The order has to be reversed: the service is updated first. A rule that denies an old action name doesn't deny the new name, so access can grow silently. Rules that match by pattern need review as well. Allowing every `list` action, for instance, lets people read each other's memories in 0.20.0.

**"Replace the old names with the new ones."** Add instead of replacing. The old release still uses the old names, so they stay in your rules for as long as you might roll back. To find the table of new names for your rules and grants, search the documentation in the new archive for `authorizer@v1`.

**"Set the authorizer version everywhere at once."** The change from `auth.server/authorizer@v1` to `auth.server/authorizer@v2` goes in the new release's settings, which are in `server.config` on Kubernetes. The old release accepts only `@v1`, and 0.20.0 doesn't start with `@v1`, so the two releases can't share one value.

**"The proxy doesn't matter."** It matters if it inspects the `X-Cma-Extension-Interface` header. Whether the check is in the service or in its proxy, have it accept both versions before you upgrade the servers.